**List Sessions in the Claude API (Managed Agents beta)**

List Sessions is the Claude API endpoint `GET /v1/sessions`, part of the Managed Agents beta. It returns sessions as a paginated list, with cursors for moving between pages. All of its query parameters are optional. They narrow the results by agent, deployment, memory store, status, creation time or archive state, and they control sort order and page size.

```
GET /v1/sessions
```